Not every `exhausted` error counts as a stop in Claude Managed Agents (beta) with async tools. An `exhausted` error is a `session.error` event whose `retry_status` (`retryStatus` in Java and PHP, `RetryStatus` in C# and Go) has the type `exhausted`. When it occurs because the thread isn't allowed to run, or isn't allowed to use its model, the server ends the thread's scripts and closes their calls. After most stops, by contrast, the scripts would stay open.